**One turn, moment by moment: a paused tool call in a Claude Managed Agents session (PHP SDK)**

This timeline follows a PHP client through a single turn on the beta Managed Agents API, using PHP SDK 1.0.0 or later.

1. The client calls `$client->beta->sessions->events->streamStream()` with a streaming Guzzle transporter. This comes first because events that predate the connection are not delivered on it.
2. It sends a `user.message` through `events->send()` and starts iterating over the stream.
3. A tool-use event arrives with `evaluatedPermission` equal to `ask`, meaning that the call is held until the client decides. The event may be `agent.tool_use` (a built-in tool) or `agent.mcp_tool_use` (an MCP tool).
4. Without leaving the loop or closing the stream, the client replies. `toolUseID` is the `id` of the event that asked, and `result` is `'allow'` or `'deny'`.
5. A `session.status_idle` event whose stop reason type is `requires_action` signals that the session is waiting on the client. The loop continues.
6. An idle event with any other stop reason ends the loop, as does `session.status_terminated`, which is checked by type alone. The client then closes the stream.

Steps 3 to 6 in code, where `approve()` is a function that you write and that returns false when the run is unattended:

```php
use Anthropic\Beta\Sessions\Events\ManagedAgentsUserToolConfirmationEventParams;

foreach ($stream as $event) {
    if (in_array($event->type, ['agent.tool_use', 'agent.mcp_tool_use'], true) && $event->evaluatedPermission === 'ask') {
        $client->beta->sessions->events->send(
            $session->id,
            events: [
                ManagedAgentsUserToolConfirmationEventParams::with(
                    result: approve($event) ? 'allow' : 'deny',
                    toolUseID: $event->id,
                ),
            ],
        );
    }
    if ($event->type === 'session.status_idle' && $event->stopReason->type !== 'requires_action') {
        break;
    }
    if ($event->type === 'session.status_terminated') {
        break;
    }
}
$stream->close();
```